Claude Desktop's built-in SSH client lost support for `diffie-hellman-*` key exchanges and DSA keys in v20.24353.0, released 2027-01-05. On third-party deployments without the Enterprise Admin Console, the release also removed those key exchanges from OpenSSH. Administrators should replace DSA keys, and either update old servers or add `ecdh-sha2-nistp521` to `KexAlgorithms` in `sshd_config`.